**Which model powers the multi-document agents recipe**

Every per-document ReAct agent in the Claude Cookbook's multi-document agents notebook (March 2, 2024) needs a language model to decide on tool calls and write answers. That model is Claude Opus 5.5, identified in code by the string `claude-opus-5-5`. To make it available in LlamaIndex, the Python code runs `from llama_index.llms.anthropic import Anthropic` and then builds the model object with `llm = Anthropic(model="claude-opus-5-5")`.